An owner who wants an unlisted or unconnected tool included in a growth report can have it added. The route is `build-connector`, which looks in the connector directory first, uses Zapier if the tool isn't there, and never builds by hand against a raw API. The newly connected tool is treated like any other optional connector, with unchanged approval gates. Anthropic's Small Business plugin has Claude offer this within the growth-pulse skill, whose named connectors are tested paths rather than a limit.